`.model("claude-opus-5-6")` selects Claude Opus 5.6 on `MessageCreateParams.builder()` in the Anthropic Java SDK, using the overload that takes the model id as a `String`. That overload works for every model id. The typed `Model.*` constants give less coverage, since they lag model launches, and a recently launched model may not have one yet.

```java
MessageCreateParams params = MessageCreateParams.builder()
    .model("claude-opus-5-6")
    .maxTokens(16000L)
    .addUserMessage("Name three rivers in Asia.")
    .build();
```